Explaining how a project builds and which conventions it follows gets repetitive when it has to be done again and again. Claude Code avoids this by capturing that information in a `CLAUDE.md` file, which Claude writes itself after reading through the project. A developer triggers the file's creation with a single command, needed only one time, entered inside Claude Code: `/init`.